**Don't build sender lookups on email alone**

A Safety Case tool on Claude Platform that looks up senders by email will find nothing for an organization without a parent organization, where the address is `null` every time. Organizations that have a parent can also receive `null`. The record carries the account's `user_id` alongside `email_address`. The beta Safety Cases API returns these two fields when a user's sign-in or a personal key sent the flagged message, in an `actor` of type `user_actor`.